**How Claude Code clients start sending telemetry to the gateway**

By default the Claude Code CLI sends no telemetry, and the Claude apps gateway can enable it for connected clients. Two keys in `gateway.yaml` must both be present: `listen.public_url` and `telemetry.forward_to`. Clients then receive `CLAUDE_CODE_ENABLE_TELEMETRY=1`, the endpoint `OTEL_EXPORTER_OTLP_ENDPOINT=<public_url>`, the protocol `OTEL_EXPORTER_OTLP_PROTOCOL=http/protobuf`, and three exporter selectors: `OTEL_METRICS_EXPORTER`, `OTEL_LOGS_EXPORTER`, and `OTEL_TRACES_EXPORTER`. Deployments that define their own telemetry labels also deliver `OTEL_RESOURCE_ATTRIBUTES`. The gateway delivers all of these through `/managed/settings`.